**Is the server API key mandatory for self-hosted Claude Managed Agents? Two colleagues gave me opposite answers.**

Each of them may be describing a different store. The setting is `server.api_key`, with the environment variable `CMA_SERVER__API_KEY`, and it has no default value. What happens without it follows from `store.backend`, the setting that picks where the server keeps its data:

- With `postgres`, you have to supply the key. The single exception is a server where `auth.refuse_server_api_key` is `true`.
- With `memory`, you can skip it. The server then creates a key itself, writes it to a file, and puts that file's path in its log.

The colleague who never set a key was perhaps running on `memory`, which is the default store and is erased by a restart.